**Unexpected helper agents after adding a consultant model**

A developer of a grant-writing assistant configured a second model for guidance and nothing else. Later she noticed the agent handing pieces of a draft to other agents that she never created.

That follows from the defaults in Claude Managed Agents (beta). With the `multiagent_20261001` type, setting only `advisor` (the model consulted mid-turn) leaves `subagents` and `workflows` enabled. The agent can therefore delegate to inline agents, which it defines itself, and start workflow runs, which are background programs running many agents.

For an agent that takes advice but does all the work alone, she disables both:

```json
{
  "multiagent": {
    "type": "multiagent_20261001",
    "advisor": { "type": "enabled", "model": "claude-opus-5-6" },
    "subagents": { "type": "disabled" },
    "workflows": { "type": "disabled" }
  }
}
```

This type and advisor models are unavailable on Amazon Bedrock.